**Q: Env vars for Zoom's CRM-Sample app?**

The phone skill of the Zoom plugin for Claude, a partner-built plugin in the anthropics/knowledge-work-plugins repository, lists four environment keys that it observed in the sample at https://github.com/zoom/CRM-Sample:

```
ZOOM_CLIENT_ID
ZOOM_CLIENT_SECRET
NEXTAUTH_URL
NEXTAUTH_SECRET
```

Two of the names begin with `ZOOM_` and two begin with `NEXTAUTH_`. The same reference file, `crm-sample-validation.md`, notes that users of the sample authenticate with Zoom OAuth and that the app handles OAuth tokens only on the server, through `next-auth` callbacks. It records the key names as observed in the sample and does not give values for them.